# Incident write-up: an AWS organization policy locked Anthropic out

**Context.** A workspace on Enterprise Frontier Safeguards (EFS, in beta) used customer-owned storage, so its Sealed Safety Data went to the company's own Amazon S3 bucket. The storage destination had been selected months earlier.

**Detection.** An engineer sending test requests saw no fresh objects under `slab/` or `safeguards-data/slab/`. That is the signal to watch, since neither a failure email nor the bucket's status alone can be trusted to reveal an outage. An empty prefix can also mean that a destination selected in the last few hours hasn't taken effect, but this one wasn't recent.

**Why users saw nothing.** Requests were still succeeding. They keep working for a grace period of up to 24 hours while Anthropic can't write, and afterward Anthropic might refuse them.

**Diagnosis.** The team checked the bucket's status first, then went through what could have changed:

- IAM roles: untouched.
- The bucket's KMS key: neither disabled nor scheduled for deletion.
- The workspace's customer-managed key, which has a separate recovery procedure: this workspace had none.
- AWS organization policy: a new policy now kept Anthropic out.

**Fix.** The team added Anthropic's AWS account to the policy.

**Communication.** The last object was about two hours old, beyond the roughly one-hour mark at which the Anthropic account team must be told at once. The team sent that message before finishing the fix, and a second one when the bucket worked again.

**Open item.** The incident stayed open after writes resumed. Once a bucket is restored, Anthropic has to run a recovery, and that recovery isn't guaranteed to succeed.